# Lab Exercise: Complete the Header of a Claude Error Wrapper in C#

**Setup.** The class below wraps calls made with Anthropic's official C# SDK and reports failures. Two `using` lines are missing.

```csharp
using System;
using System.Threading.Tasks;
using ________;   // blank A
using ________;   // blank B

static class SafeCall
{
    public static async Task Run(AnthropicClient client, Func<AnthropicClient, Task> work)
    {
        try { await work(client); }
        catch (AnthropicRateLimitException) { Console.WriteLine("Rate limited."); }
        catch (Anthropic5xxException) { Console.WriteLine("5xx error."); }
        catch (AnthropicApiException) { Console.WriteLine("API error."); }
    }
}
```

**Tasks.**

1. Fill blank A so that `AnthropicClient` resolves.
2. Fill blank B so that the three `catch` clauses resolve.
3. A classmate's application is written against Microsoft.Extensions.AI and relies on function invocation. State whether the official SDK can serve it.

**Answers.**

1. Blank A is `Anthropic`. The root namespace supplies the client class, and the same import makes the SDK's top-level options available.
2. Blank B is `Anthropic.Exceptions`. All three classes caught above, `AnthropicRateLimitException`, `Anthropic5xxException` and `AnthropicApiException`, are defined there, together with further exception types that this wrapper does not name.
3. It can. The C# SDK supports integration with `IChatClient`, the Microsoft.Extensions.AI interface, including function invocation, so the classmate can use Claude from that application.

**Frequent mistakes.** Students often put `Anthropic.Models.Messages` in blank A because most request code imports it, but that namespace holds non-beta request and response types, and `AnthropicClient` is in `Anthropic`. Others leave blank B empty on the assumption that `using Anthropic;` covers the exception classes, which have their own namespace and need their own line.